**The `{"type": "agent"}` entry form**

`{"type": "agent", "id": agent.id}` points a `predefined_agents` list in Claude Managed Agents (beta) at an agent created earlier. The string `agent.id` by itself is shorthand for the same entry. Without `version`, the reference is pinned to that agent's latest version when the listing agent is created, or when an update sends the list. Adding `version` pins one specific version. The three spellings, used with the `multiagent_20261001` type (not on Amazon Bedrock), are:

```python
{"type": "agent", "id": agent.id}
agent.id
{"type": "agent", "id": agent.id, "version": agent.version}
```